`output_config.effort` is the single request parameter that controls how much Claude Sonnet 5.6 thinks. A Messages API request to this model can't set a thinking budget and can't turn thinking off. At `"low"`, Claude Sonnet 5.6 thinks less and can skip thinking on simpler requests. The trade-off is that it also checks its work less. In Python:

```python
client.messages.create(
    model="claude-sonnet-5-6",
    max_tokens=20000,
    output_config={"effort": "low"},
    messages=[{"role": "user", "content": "..."}],
)
```